Sofia is in a waiting room, steering a Claude Code session on her home computer from her phone. The next step is a tricky concurrency bug, and she wants a different model for it without altering what tomorrow's sessions use.

Remote Control, which connects the Claude app or claude.ai/code to a session on her machine, supports this. When she picks a model from a connected device, Claude Code runs the session on that model. This requires Claude Code v2.1.238 or later.

The method matters for her goal. A model picked from the device's model control applies to the current session only, so that is the one she should use. Sending the command from the device to an interactive session goes further:

```text
/model <name>
```

It also sets her default for new sessions, which fits only when she wants the change to last.